**Decision guide: should this Claude prompt include examples?**

Sample input/output pairs placed in a prompt guide Claude's responses. The technique goes by the names one-shot and multi-shot prompting, and it is one of the most effective in prompt engineering. The questions below show where it pays off.

**Does the response have to match a complex format?** If you need a specific JSON structure, include an example that displays it. Defining complex output formats is one of the main uses of examples, and the technique is especially useful when outputs must be consistent and well formatted.

**Are there inputs where the obvious answer is wrong?** Those are corner cases, or edge scenarios, and examples are particularly good at capturing them. Use the technique when such cases have to be handled reliably.

**Is quality easier to show than to describe?** A sample response lets Claude see exactly what "good" output looks like.

**Is the scenario tricky?** Provide several examples, which is what multi-shot prompting means. Detecting sarcasm while sorting tweets into positive and negative is a scenario of this kind.

After deciding to add examples, choose them against two criteria:

| Criterion | What to include |
|---|---|
| Representative coverage | Examples that span your most important use cases |
| Difficulty | Corner cases that might trip up the model |

For a tweet classifier, that could mean an ordinary positive tweet, an ordinary negative tweet, and a sarcastic one whose cheerful wording hides a complaint.